As a feature, structured outputs is stable, and it is also stable on every one of its seven supported platforms. It makes Claude's response follow a JSON schema sent with the request. The platforms are:

- Claude API
- Amazon Bedrock
- Amazon Bedrock (bedrock-runtime)
- Claude Platform on AWS
- Claude Models on Google Cloud (Anthropic managed)
- Claude Models on Google Cloud (Google managed)
- Microsoft Foundry